**We run Claude Code through Google Cloud, and this morning it greeted me with "Google Cloud credentials expired or invalid." Is that a permissions thing?**

It's a credential problem. Your Google Cloud credentials for Google Cloud's Agent Platform expired or were rejected. The request returned a 401, which is how Agent Platform reports credential expiry:

```text
Google Cloud credentials expired or invalid · refresh your Google Cloud credentials (application default sign-in, or the key file in GOOGLE_APPLICATION_CREDENTIALS) and retry · API Error: 401 ...
```

The hint in the middle varies with your setup. Authorization denials, such as a missing IAM permission, arrive as a 403 and show in Claude Code as `Google Cloud authentication failed`.